**Do Java tools need static singletons to reach my objects?**

*Since the Claude Java SDK builds the input object for a tool call, I assumed my database client or API wrapper would have to be global. True?*

No. The SDK parses the input into your input class, but the function of a `BetaRunnableTool` in the beta tool runner is a lambda that you write, so it can use objects from the surrounding application. Create the object as usual and refer to it in the lambda. Below, `WeatherService` stands for a class your application already has, and `GetWeather` is an input class with public `location` and `unit` fields.

```java
WeatherService weatherService = new WeatherService();

BetaRunnableTool getWeather = BetaRunnableTool.of(
    GetWeather.class,
    input -> BetaToolResultBlockParam.Content.ofString(
        weatherService.currentWeather(input.location, input.unit)));
```